**How connector use in a meeting is attributed**

If Claude uses a member's connectors during a meeting, the Claude API's beta Analytics API reports that activity as the member's own usage. The same treatment applies to Claude Meetings usage generally when it is something other than work run for the organization. A report filtered to the `BetaAnalyticsProductFilter` value `claude_meetings` therefore leaves this member-attributed usage out.